**Checking on or stopping background work in VS Code**

Suppose a dev server is running as a background task in your Claude Code session in VS Code, and you want to see what it's doing or shut it down. The place for that is the agent map, which lists a session's background tasks along with its subagents. Click the row for the item to bring up its card, where its activity can be read and the work can be stopped. To open the agent map, enter `/tasks` in the extension's prompt box.